# Retrieving One Skill with the Claude API

The Claude API has an endpoint called Get Skill that fetches a single skill by its identifier. It belongs to the beta part of the Claude API reference, and its method and path are `GET /v1/skills/{skill_id}`.

The request has exactly one path parameter. `skill_id` is a string that uniquely identifies the skill. The format and length of skill IDs may change over time, so an application should store an ID and send it back unchanged, without depending on how it looks.

A call to the Claude API at `api.anthropic.com` sends the API key as a bearer token:

```bash
curl https://api.anthropic.com/v1/skills/$SKILL_ID \
    -H 'anthropic-version: 2026-10-21' \
    -H "Authorization: Bearer $ANTHROPIC_API_KEY"
```

What comes back is a `BetaSkill` object. This is an example of a response with status 200:

```json
{
  "id": "skill_01JAbcdefghijklmnopqrstuvw",
  "created_at": "2024-10-30T23:58:27.427722Z",
  "display_name": "display_name",
  "latest_version_id": "latest_version_id",
  "source": {
    "type": "custom"
  },
  "type": "skill",
  "updated_at": "2024-10-30T23:58:27.427722Z"
}
```

Seven top-level fields appear in the example: `id`, `created_at`, `display_name`, `latest_version_id`, `source`, `type` and `updated_at`. Two different keys are named `type`. The outer one has the value `"skill"`, while the one nested inside `source` has the value `"custom"`, because `source` is an object and not a plain string. Both `created_at` and `updated_at` hold timestamps, written like `2024-10-30T23:58:27.427722Z`. The sample `id` is `skill_01JAbcdefghijklmnopqrstuvw`, which illustrates one ID and doesn't fix the shape of all of them.